The name of a Keycloak client scope isn't a free choice in a realm that accepts workload authorization grants from self-hosted Claude Managed Agents. It is the name of the MCP server scope that the client scope stands for. On the client scope's **Settings** tab, **Include in token scope** is turned on. The administrator therefore collects the MCP server's exact scope names, along with its exact URL, before beginning.